# Review comments on two Linked billing runbooks

A team using Linked billing (beta, Claude API), where customers pay for Claude usage through their own Claude organization, submitted these drafts. The operator service account is the account that bills linked customers. The default workspace is where requests with customers' own access tokens run.

**Draft A: move the default workspace**

```
1. Archive old workspace
2. Change workspace, Save
3. Refresh all tokens immediately
```

Archiving must come last, since it revokes the OAuth tokens of that workspace's customers. Begin by checking that the operator service account is a member of the new workspace. Then use **Change workspace** and **Save** on the **Client authentication** tab. Add a wait of a few minutes before refreshing: earlier refreshes can return tokens tied to the old workspace, because `auth.claude.com` hasn't received the change. The draft also omits customers with no refresh token, who must approve again with the same scope.

**Draft B: replace an archived operator**

```
1. Unlink customers through the unlink endpoint
2. Select new service account
3. Keep stored tokens
```

Step 1 can't work, because the endpoint depends on the archived account. Unlink in the Claude Console. Before that, agree on a time with each customer, as someone there with the Admin or Billing role has to link again. Step 2 needs detail: create the service account and its federation rule, ensure membership in the default workspace, then click **Change** under **Operator service account**, select it, and click **Change service account**. Switch the back end to the new identity and wait a few minutes. Step 3 is wrong. Customers link again with their existing user profiles, and the new connection IDs and OAuth tokens replace the stored ones.